**How Claude learns which conversation to answer in a channel**

When a message reaches Claude Code through a channel, an MCP server that forwards external events, Claude needs to know how the message is wrapped and how to respond. The sample server `webhook.ts` (TypeScript) spells this out in plain text: look for `<channel source="webhook" chat_id="...">`, call the reply tool, and pass along the tag's `chat_id`. That guidance is supplied as the `instructions` option of the `Server` constructor, shown below. Team and Enterprise organizations must opt in to channels, which are a research preview.

```ts
instructions:
  'Messages arrive as <channel source="webhook" chat_id="...">. ' +
  'Reply with the reply tool, passing the chat_id from the tag.',
```